`DISABLE_TELEMETRY` is an environment variable that turns off Claude Code's operational telemetry when set to `1`. It is relevant to Claude Enterprise organizations with a customer-managed encryption key (CMEK): when Claude Code connects through an LLM gateway or proxy, meaning a custom `ANTHROPIC_BASE_URL`, CMEK does not apply to that telemetry. In a shell:

```bash
export DISABLE_TELEMETRY=1
```